The `user` role must belong to the first entry in `messages` on a Claude API request, and opening with `assistant` returns a 400. The `model` value has a separate failure: a typo in the ID returns a 404. This body avoids both mistakes by using a valid ID and beginning with a user turn:

```json
{
  "model": "claude-opus-5-6",
  "max_tokens": 512,
  "messages": [{"role": "user", "content": "What is a leap year?"}]
}
```